**Size limits for a skill served over MCP?**

*Max files and max bytes per skill?*

SEP-2640, the MCP Skills Extension proposal (created 2026-04-23, status Final), fixes two limits, both per skill. The first is 512 entries in the skill's `resources` array, which lists the skill's files. `SKILL.md` counts as one of those entries, leaving room for 511 supporting files. The second is a total file size of 16 MiB, or 16,777,216 bytes, calculated as the sum of the `size` values across the skill's `resources`. The numbers are fixed so that servers know what every conforming host will accept and hosts know what they must be prepared to handle.